A remote Model Context Protocol (MCP) server that uses OAuth 2.0 over HTTP or SSE expects a sign-in from the Claude Code user. Certain servers require pre-configured credentials beforehand, and certain Anthropic-hosted connectors get connected on claude.ai rather than from Claude Code. For the sign-in itself, pick the command by where you are working. At the prompt of an interactive session it is `/mcp`, and at a shell prompt it is `claude mcp login <name>`.